**Q: I copied my bash tool entry to make a code execution one, `input_examples` and all. Are the optional fields the same for both?**

Almost, but take `input_examples` out. In the beta Claude Messages API, that field is listed on the bash definitions (`bash_20241022` and `bash_20250124`) and on none of the code execution definitions.

Code execution has four optional fields: `allowed_callers`, `cache_control`, the boolean `defer_loading` and the boolean `strict`. The set is identical across `code_execution_20250522`, `code_execution_20250825`, `code_execution_20260120` and `code_execution_20260521`. Remember to change `name` as well, since it is fixed as `"code_execution"`. An entry that stays within the listed fields looks like this:

```json
{
  "type": "code_execution_20260120",
  "name": "code_execution",
  "defer_loading": false,
  "strict": true
}
```